Tomás runs operations at a design studio and is building a read-only panel on top of Zoom chat. It should show the studio's shared spaces, the messages pinned in a channel, and details about a file someone posted. Nothing on the panel changes data.

The classic OAuth scope that matches is `chat:read`, described as "View Chat Message Info". A scope is a named permission that an app requests from Zoom. According to the classic scopes reference in the Zoom plugin of Anthropic's knowledge-work-plugins repository, `chat:read` has seven associated APIs: List shared spaces, Get a shared space, List shared space members, List shared space channels, List custom emojis, List pinned history messages of channel, and Get file info.

Every call on Tomás's panel appears in that list, including the file lookup, so `chat:read` is the scope he requests.